**Briefing: Linux rules in Anthropic Sandbox Runtime that do less, or more, than written**

On Linux, Anthropic Sandbox Runtime (srt) relies on bubblewrap, which binds concrete paths. Some filesystem entries cannot be turned into such paths as written, and the outcome differs by case.

**Cases where less is restricted than expected**

- *Read globs with no literal start.* A `denyRead` or `allowRead` pattern needs a literal directory to begin from, and a relative pattern begins at the current directory. A wildcard in the first path component, as in `/**/*.pem` or `/opt*/keys/**`, causes the pattern to be skipped. A skipped pattern hides nothing: as a `denyRead`, or as the path of a `mode: "deny"` credential file, it leaves every matching file readable.
- *Write globs.* `allowWrite` and `denyWrite` expect literal paths. A trailing `/**` is dropped (`src/**` means `src`), and other globs are skipped unless the entry also names an existing path, which is then applied.
- *Symlinks whose target cannot be looked at.* Such a link is not followed. When a `denyRead` pattern would continue through the link rather than match it, nothing is denied for it and what lies behind it is not masked. A link of that kind that is itself a match is still denied, under its own spelling.

**Cases where more is hidden**

- A directory that the glob expansion cannot list is denied whole. Nothing beneath it is bound back, `allowRead` and `allowWrite` paths included, because matches under them cannot be found. The same applies to an entry listed without a type that cannot be looked at and may be a directory.
- A `denyRead` entry that cannot be inspected, or that leads to `/`, hides the nearest directory above it instead.

**Detection.** `SandboxManager.getLinuxGlobPatternWarnings()` returns the skipped entries for the embedding program to show, write patterns first. A line under `SRT_DEBUG` is the only other sign.